The `study-plan` skill in Anthropic's claude-for-legal Law Student plugin normally checks a student's weekly study hours against their job, family and other commitments. If the student declines to share that context, for example by saying "just build it", the skill tells Claude to respect the choice but add this entry to `confidence_flags`:

```
Life-context check declined; plan assumes [N] hours/week is sustainable. Revisit at end of week 2 if adherence is below [X]%.
```